**New to Claude Code's auto mode here. What does it trust before I configure anything?**

Only the repository you're working in and the remotes configured for it. The classifier that reviews tool calls in auto mode learns your boundary from the trust slots of `autoMode.environment`, and there are six: Trusted repo, Source control, Trusted internal domains, Trusted cloud buckets, Key internal services, and Internal package registry. The first two start out pointing at the working repository and its configured remotes. The remaining four start as `None configured`. Your internal domains, buckets, CI server, and private registry are therefore all untrusted until you add entries for them.